**Preserved-thinking 400 on Bedrock and Vertex AI: the first-use date**

The preserved-thinking 400 is the error returned when a replayed `thinking` block no longer matches the conversation sent with it. For Claude Fable 5.1, Claude Opus 5.5, Claude Sonnet 5.5 and Claude Haiku 5.5 on Amazon Bedrock or Google Cloud Vertex AI, with the request field `prefix_mismatch_behavior` unset, it applies to accounts and projects that first used Claude on that platform on or after August 31, 2026. An account or project with an earlier first use might receive it or might not.